**What "No seat assigned" means for a Claude Enterprise member**

"No seat assigned" is the status of a Claude Enterprise member whose seat has been unassigned. It has three effects. The person is still part of the organization. They cannot use Claude until they are given a seat again. They are also left out of the count toward the organization's seat limit. Pending invitations are treated differently and do count toward that limit.